A freelance bookkeeper named Dalia keeps a short list of add-ons she might try with Claude. A colleague mentioned one by name over lunch, and before adding it to her list she wants to know two things: whether it appears in the plugin marketplace on claude.com, and whether the listing carries any mark from Anthropic.

The plugin is Reco, and the answer to both questions is yes. Reco has its own page in the Claude plugin marketplace on claude.com, at https://claude.com/marketplace/plugins/reco. That listing is marked "Anthropic verified".

To confirm this herself, Dalia opens the address and looks under the name Reco, where the words "Anthropic verified" appear. The same page has a "Plugin source" entry with a "View source" link. In her list she writes: Reco, Claude plugin marketplace, "Anthropic verified".